Amara, an HR operations specialist at a logistics company, handles joiners and leavers in Claude. When the IT director resigns, she is asked to take away his top-level rights and promote his deputy, and she finds that she can do neither.

The company uses the Claude Enterprise plan, where Amara's role is set to "Custom" and her custom role has User Management at "Can manage." That admin permission lets her invite members, change member roles, remove members, and manage pending invitations. Admin permissions, however, can't grant or revoke the built-in Owner, Admin, or Primary Owner roles, and only Owners can manage other Owners.

Adding further admin permission areas to her role won't change this. Managing Owners and Admins remains available only to Owners and Primary Owners, so Amara should ask one of them to make both changes.